**Briefing for executive sponsors: pilot oversight and governance**

*Subject: recommendations from "Step 1: Lay the foundation" in Anthropic's Enterprise AI Transformation Guide*

**How the pilot gets watched.** The guide advises that pilot success metrics be tracked every week so issues surface early, then reviewed every month to reveal trends. Course corrections should come from data rather than assumptions. The stated benefit is twofold: accountability, and growing confidence in the AI initiatives.

**What reaches executives.** The guide suggests considering a review cadence with three parts. Stakeholders hold regular reviews backed by weekly dashboards, the business meets monthly, and executives receive a briefing each quarter. That quarterly briefing should synthesize the pilot's findings into strategic recommendations. Executives should expect it to pair quantitative metrics with qualitative feedback, including user testimonials and specific use cases.

**Why governance is on the agenda.** In the guide's view, an AI governance framework is critical to any enterprise AI transformation. It allows innovation to proceed while risk is managed, using policies that weigh protection against productivity. The four critical components that the guide names are:

- access controls
- usage guidelines
- quality standards
- compliance protocols

**When to act.** On timing the guide is direct: "The earlier you prioritize governance and compliance, the more successful your AI transformation will be in the long-term."